# Decision Guide: Should This Creative Task Go to AI?

Claude Academy's AI Fluency for Creative Work course teaches the Delegation-Diligence loop as a way to break down when and how to apply AI to creative work. Stepping back and not delegating is one of the outcomes that the loop trains you to recognize. The questions below follow its logic.

**What is your default?** In the course's Decision Memo exercise, the default is no AI. One real project goes through the full outer loop, the analysis determines whether and how you opt in, and the result is a single page recording a decision you can stand behind.

**Do you know what you want?** If not, stop here. Turning to AI without knowing what you want is the pitfall that the course labels immediate. Getting clear on the problem is called Problem Awareness, and it opens Delegation.

**Do you understand the tool?** If not, the decision has to wait. This is Platform Awareness, the second step of Delegation, and the course's reasoning is that nobody can decide what to give a tool that they do not understand.

**Are both answers yes?** Then move to Task Delegation, the step that assigns the work. It follows Problem Awareness and Platform Awareness and never precedes them.

| Your state | Next move |
|---|---|
| Goal unclear | Problem Awareness |
| Goal clear, tool not understood | Platform Awareness |
| Goal clear, tool understood | Task Delegation |